**I run our certificate system. What do I issue for a Claude Enterprise MCP tunnel using "Your own server certificate"? I'd normally sign from an intermediate.**

Here the server certificate comes directly from the root. In your certificate system, create a self-signed root certificate authority (CA) dedicated to the tunnel that meets all of the tunnel's CA certificate requirements, and save its certificate as `ca.crt`. Issue `tls.crt` and `tls.key` straight from that CA, meeting all the server certificate requirements. For names, take the domain from the tunnel's page in claude.ai and use one of two forms: the wildcard `*.<your-tunnel-domain>`, or the hostname of each route. A route named `docs` on the domain `abc123.tunnel.anthropic.com` has the hostname `docs.abc123.tunnel.anthropic.com`.